**Q: Our connector comes back from a reconnect with reworded tools. I assumed the mid-conversation tool change beta covered this. Why can't I express it?**

With `mid-conversation-tool-changes-2026-07-01`, `tool_addition` works by reference, so it has no way to say that an existing tool now has a different description. A connector whose list shifts on reconnect therefore has no natural append-only form. That matters on Claude API models with preserved thinking, such as Claude Opus 5.5, where the set of `tools` is part of what each `thinking` block's `signature` records. A strict workaround exists in three moves: declare the revised tool under a new name with `defer_loading: true`, announce that name with `tool_addition`, and withdraw the old name with `tool_removal`. Freezing the tool's text for the conversation is simpler and is recommended where `inline-tools-2026-09-15` is unavailable.